An online furniture shop runs a Go web service with a returns assistant. The HTTP handler does two things whenever a shopper opens the chat: it defines the assistant from scratch, then starts the conversation. A reviewer asks whether the first step belongs there.

It does not. In Claude Managed Agents, the agent (the stored definition of model, system prompt and tools) is persistent, so the Go SDK call `client.Beta.Agents.New` should stay out of the request path. In production, the create call belongs in setup. The shop runs it ahead of time and keeps the returned agent ID, and the handler calls only `client.Beta.Sessions.New` with that ID.

Creating agents in Go code is meant for cases where provisioning has to be programmatic. Otherwise the recommended route is to define the agent in a version-controlled file and sync it with the `ant apply` CLI command.